A customer success manager, Aisha, reads a generated plan and wonders why one contact has a role while another, a director she has never spoken to, has none.

The Common Room plugin's `generate-account-plan` command, in Anthropic's `anthropics/knowledge-work-plugins` repository, gives Claude an order of evidence for sorting contacts into Champion, Economic Buyer, Influencer, End User or Unknown:

1. Use Spark persona data if it is available. Spark is one of the sources of research in Common Room's data.
2. If Spark is unavailable, infer the role from engagement patterns and activity recency, meaning how the person engages and how recently.
3. If no activity data exists either, classify the contact as Unknown.

Under these rules, a director with neither Spark persona data nor any activity data is labeled Unknown. For the other contact, Aisha can expect the role to rest on Spark or on observed activity.